**Cash flow checks in the lbo-model skill: what's on the list?**

Where a leveraged buyout model has a cash flow statement, the verification checklist in Anthropic's lbo-model skill (model-builder plugin, financial-services repository) has Claude confirm these points: the statement starts with the correct income figure, non-cash items are added or subtracted appropriately, working capital changes carry the correct signs, cash balances are consistent across statements, and Ending Cash = Beginning Cash + Net Cash Flow.

Supporting schedules get their own test. A roll-forward schedule, which carries a balance from one period to the next, must balance as Beginning + Changes = Ending, and the schedules must link correctly to the main statements.